Endpoints under `https://api.anthropic.com/v1/compliance/transparency_log/` serve the Access Transparency transparency log (beta) and expect the usual Compliance API headers: your Compliance Access Key in `x-api-key`, plus `anthropic-version`.

```bash
curl --fail-with-body -sS \
  "https://api.anthropic.com/v1/compliance/transparency_log/keys" \
  -H "x-api-key: $ANTHROPIC_COMPLIANCE_ACCESS_KEY" \
  -H "anthropic-version: 2026-10-21"
```

This request fetches the verifier key set. It returns `400` when the Compliance API is not enabled for your organization, and also when the `anthropic-version` value is empty or is not an available version.